The `cold-start-interview` skill of the `product-legal` plugin (anthropics/claude-for-legal, Anthropic's GitHub repository) begins by reading `~/.claude/plugins/config/claude-for-legal/product-legal/CLAUDE.md` and branches on what it finds:

- File does not exist: start the interview.
- File contains `<!-- SETUP PAUSED AT: -->`: greet the user and offer to resume from that section.
- File has `[PLACEHOLDER]` markers but no pause comment: offer to start fresh or resume where the placeholders begin.
- File is populated, with neither placeholders nor a pause comment: skip unless `--redo` is given.